A toy retailer's developer keeps a short list of banned words in front of a support chatbot running on `claude-opus-5-6`. One afternoon a visitor spends twenty messages trying to trick it into crude jokes, using none of the listed words. The developer wonders whether extra protection is even necessary.

Anthropic describes Claude as inherently resilient to misuse, out-of-scope queries and inappropriate responses. Even so, preventing these risks matters when deploying a chatbot, especially in customer service, and additional steps strengthen its guardrails.

The visitor's attempt is a jailbreak: an effort to exploit model vulnerabilities to generate inappropriate content. Methods that mitigate jailbreaks include harmlessness screens and input validation. For the toy retailer, these are added on top of Claude's own resilience and sit among other guardrails, such as increasing output consistency so the chatbot stays in character.